**The `"tracer_provider"` key in Python's `open_telemetry` dict**

`"tracer_provider"` is a top-level key of the `open_telemetry` dict in the Anthropic Python SDK. It selects the tracer provider, OpenTelemetry's object for creating spans and passing them to an exporter, that receives the SDK's spans. Without it, the provider your application registered gets them. Content settings sit one level down, under `traces`:

```python
client = Anthropic(
    open_telemetry={"tracer_provider": provider, "traces": {"content_mode": "content"}}
)
```

Passing this dict overrides all `ANTHROPIC_OPEN_TELEMETRY*` environment variables for the client.